Before sending a fixed thinking budget to the Claude API, check the model ID in the request. The supported IDs are `claude-opus-4-5-20251101`, `claude-haiku-4-5-20251001`, `claude-sonnet-4-6`, `claude-opus-4-6`, and `claude-mythos-preview`. These five make up the support list for extended thinking, the deprecated mode enabled by `thinking.type: "enabled"` with `budget_tokens`. Model coverage differs by platform: on Microsoft Foundry (hosted on Azure), for instance, the one model offered with the feature is Claude Haiku 4.5.